**Two ways out of a failed agent turn**

Either let the agent carry on or collect the results without it: those are the choices after an agent's turn fails in a Claude Managed Agents (beta) session with dynamic workflow runs. Sending a `user.message` does the first. Reading the result in each run's `workflow_run.status_ended` event does the second, where `result.type` `completed` means the workflow finished and not that the work passed. A client concludes that the turn failed when the session stays put, never returning to `running` by itself, after an idle with stop reason `retries_exhausted`.